In its second step, "Categorize and Prioritize," the ticket-triage skill of Anthropic's customer-support plugin gives Claude three assignments. Every ticket receives a primary category, and it may also receive an optional secondary category. Each ticket gets a priority between P1 and P4, chosen on the basis of impact and urgency. Claude is also told to identify the product area that the issue maps to.